Wingspan is a plugin listed in the Claude marketplace at claude.com/marketplace/plugins/wingspan. With it, a user can ask Claude about the contractors they pay through Wingspan, how much they owe those contractors, and what is holding up a payment. The plugin also handles write tasks: onboarding contractors and logging payments as drafts. A preview is shown before anything is written.